**Classifying with complex rules and little training data**

Some classification problems combine complex business rules with only a limited amount of training data. For that situation in particular, the Claude Cookbooks offer a walkthrough that covers preparing the data, engineering prompts with retrieval-augmented generation (RAG), testing, and evaluating the results. It sits in the `capabilities` directory of anthropics/claude-cookbooks under the title "Classification with Claude".